A failed semantic-model refresh, a stale report, a gateway issue, or a change in a source are the four Power BI problems that one skill in the Claude marketplace is listed as diagnosing. The skill is part of the plugin Power BI Skills - Automations.app, whose list of included skills identifies it as `power-bi-refresh-triage`.